# Troubleshooting MCP Sampling: A Tool Use Without a Result

**Applies to:** servers that use tools in Model Context Protocol (MCP) sampling, where a server requests model completions through the client. Sampling is deprecated as of protocol version `2026-07-28`; new implementations SHOULD NOT adopt it, and existing ones SHOULD move to direct integration with LLM provider APIs.

**Situation.** The message history of a `sampling/createMessage` request reads:

1. User: "What's the weather like in Paris and London?"
2. Assistant: tool uses `call_abc123` (`get_weather` for Paris) and `call_def456` (`get_weather` for London)
3. User: a tool result for `call_abc123` only
4. Assistant: a text response

**Diagnosis.** This sequence is invalid because `call_def456` was never resolved. After an assistant message containing `ToolUseContent` blocks, the very next message MUST be a user message made entirely of `ToolResultContent` blocks, and each tool use `id` must reappear as the `toolUseId` of one result.

**Fix.** Put the Paris result ("18°C, partly cloudy") and the London result ("15°C, rainy") into that one user message at step 3, ahead of the assistant's text. The single-block form below is a valid tool result message, but it resolves just one tool use, so it fits only a turn with one call:

```json
{
  "role": "user",
  "content": {
    "type": "tool_result",
    "toolUseId": "call_123",
    "content": [{ "type": "text", "text": "Result data" }]
  }
}
```

**Why the rule exists.** Matching every use with a result guarantees that tool uses are settled before the conversation moves on. It allows provider APIs to handle several tool uses concurrently and fetch their results in parallel, and it keeps the exchange in a consistent request-response pattern.